**Following an MCP server's request for input with hooks**

When an MCP server connected to Claude Code needs something from you, a `Notification` hook can track each stage. A form left waiting while you go roughly six seconds without typing produces `elicitation_dialog`. A request to open a URL in the browser, after the same pause, produces `elicitation_url_dialog`. The moment a response travels back to the server is signaled by `elicitation_response`, and the server's report that a URL-mode elicitation has finished is signaled by `elicitation_complete`.